# Code review: a shell guard in the Python Claude Agent SDK

The submitted change adds a `PreToolUse` hook, a callback that runs before a tool call. `looks_safe` is the author's own helper.

```python
async def shell_guard(input_data, tool_use_id, context):
    decision = "allow" if looks_safe(input_data["tool_input"]) else "deny"
    return {
        "hookSpecificOutput": {
            "hookEventName": input_data["hook_event_name"],
            "permissionDecision": decision,
        }
    }

options = ClaudeAgentOptions(
    hooks={"PreToolUse": [HookMatcher(hooks=[shell_guard])]}
)
```

**Comment 1: add a matcher.** This `HookMatcher` has no pattern, so `shell_guard` runs for every `PreToolUse` event, whichever tool is being called. Write `HookMatcher(matcher="Bash", hooks=[shell_guard])` so that it targets the tool it was designed for.

**Comment 2: expect Monitor commands too.** On Claude Code v2.1.314 or later, callbacks behind a `"Bash"` matcher also run on `PreToolUse` and `PermissionRequest` for Monitor commands. They can deny those commands but can't approve them, so the `"allow"` branch won't approve a Monitor command.

**Comment 3: decide whether you mean "allow" or "no opinion".** `permissionDecision` accepts `"allow"`, `"deny"`, `"ask"` or `"defer"`. If the guard exists only to stop bad commands, return `{}` on the safe path. An empty object makes no decision and leaves the call to the normal permission flow.

**Comment 4: explain denials.** Set `permissionDecisionReason` next to `permissionDecision` inside `hookSpecificOutput`. The same object also accepts `updatedInput` if the guard should later modify a call.

**Comment 5: account for other hooks.** When several `PreToolUse` hooks disagree, the order of priority is `deny`, then `defer`, then `ask`, then `allow`. A denial from this guard beats every other answer, while its `"allow"` loses to any of the other three.